# Why effort comes before wording

Developers have two ways to shift how much Claude reasons under adaptive thinking, the mode in which the model settles for each request whether to think and for how long. One is the effort setting, with levels from `low` to `max`. The other is an instruction in the prompt. They are not equally dependable.

Effort levels are calibrated, and that is the reason to try them first. Prompt instructions react to the precise words used. A soft hint may change nothing, and the remedy in that case is to say the thing more directly, as in `Answer directly without deliberating.` at the end of a user message.

Cutting thinking by prompt carries a risk: tasks that depend on reasoning can come out worse. Some cautions are tied to model versions. On Claude Sonnet 5.6, a request for a direct answer can lead to errors in multistep calculations. On Claude Fable 5.2, Claude Sonnet 5.5 and Claude Haiku 5.5, a prompt doesn't reliably reduce thinking, and lowering effort is the alternative.

Consider a recipe app that calls Claude Opus 5.5 through the Claude Messages API and sees long reasoning on simple substitution questions. A sound order of work would be:

1. Lower the effort level.
2. Add prompt guidance only if Claude still thinks too much at that level.
3. Sharpen the phrasing if the first attempt has no effect.

Each step needs evidence. Follow `thinking_tokens`, the reasoning count in a response's usage, over a sample of real traffic, and replay identical requests with and without the step before it reaches users.